Someone signs in with `ant auth login`, runs a Claude Platform `ant` CLI command without naming a profile, and finds that the API request used a different credential than the active profile's. A likely cause is a variable left over in the shell from earlier work. The CLI flags this situation with a note written to stderr. The two variables that win over the active profile in this way are `ANTHROPIC_AUTH_TOKEN` and `ANTHROPIC_API_KEY`.